Setting a timer on an upload and being certain the data is gone are different things in the Claude Files API. An expiry, given in Java through `FileUploadParams.builder().expiresInSeconds(...)`, decides when the file expires and does not guarantee its deletion. A developer planning to depend on expiry for data handling should first go to `https://platform.claude.com/docs/en/build-with-claude/files.md` and read the part titled File expiration.